**Q: Retros are for the humans, right? Is there any point including our AI agent?**

Agents take part too. Claude Academy's checklist for human-agent teams recommends a weekly retro, a look back at the end of every week, in which both agents and humans share what's working and what requires adjustment. The purpose is to improve the team's process. There is also a follow-up step that falls to the agents: ask the agents on your team to save what was shared so that other agents can use it later. A retro run this way has three parts: it happens weekly, people and agents both contribute, and the agents keep the notes for reuse.